A personal trainer has a folder of client transformation photos and wants them in his next campaign, along with a line about what his program does for people's health. He plans to start running the ads this week.

The ad-manager skill in Anthropic's Small Business plugin warns about this kind of content in its ad copy reference. Under "Watch platform rules," it lists three things that are restricted on most ad platforms: personal attributes, health claims, and before-and-after imagery. The trainer's plan touches two of them, the transformation photos and the health line. The reference gives a practical reason to check before submitting: a rejected ad wastes days. With a launch planned for this week, those are the parts of the draft most likely to stall the campaign.